**`connect-token`, `tls.crt` and `tls.key`: one file mount each**

`./data/connect-token`, `./data/tls.crt` and `./data/tls.key` each appear as a file mount in exactly one service of the reference Compose file for a Claude Enterprise MCP tunnel. The connect token goes to `tunnel-client`, while the certificate and its key go to `mcp-proxy`. All three are bind mounts with `read_only: true` and `create_host_path: false`. Apart from these two TLS files, the proxy mounts its config file and nothing more, because it must not read the certificate authority (CA) key or the connect token.

```yaml
      - {type: bind, source: ./data/connect-token, target: /etc/tunnel-client/connect-token, read_only: true, bind: {create_host_path: false}}
```